A district curriculum director worries that AI-made lessons will turn out to be published curriculum pages copied word for word. His teachers use Claude with the Learning Commons Knowledge Graph, a connector whose data includes curriculum materials, and he asks what may be borrowed from them.

The copyright guardrail in Anthropic's `k12-lesson-plan-creation` skill opens with "Always write original content." Knowledge Graph curriculum materials may inform only six things: structure, scope, text selection, phenomenon selection, problem context and lesson-arc design.

The guardrail then lists what Claude must never reproduce verbatim from those materials: student-facing text, teacher notes, comprehension questions, investigation prompts, discussion questions, activity narratives and problem contexts. Problem context is on both lists. Curriculum materials can inform the context of a problem, but Claude has to write the wording itself.